The Batch API is the recommended route for any Claude Platform request that nobody is waiting on. It bills each token at 50% off and returns results within 24 hours. The interactive path stays in place for the remaining traffic, where someone needs the response now. Splitting requests this way lowers spend without touching output quality.